**Q: How literal is `file_path` matching in the Claude Office add-in's `access_policies`? Some of our users reach the same share through a mapped drive.**

Very literal. `file_path` compares against the open document's path or URL as Office reports it, with three normalizations only: ASCII letters are case-folded, `\` and `/` count as the same separator in Windows paths, and a `file:` URL is read as the path it names.

Aliases aren't resolved, so a mapped drive letter, DFS namespace or other server name needs its own identifier. End prefixes with a separator, because `//fileserver/restricted` also matches `//fileserver/restricted-archive/`. SharePoint and OneDrive report percent-encoded URLs, so encode the prefix likewise (`%20` for a space). Non-ASCII characters must match exactly.

```json
{ "type": "file_path", "startsWith": "//fileserver/restricted/" }
```